**Making the 3P option appear on the Claude Desktop sign-in screen**

On a single machine, the sign-in screen gains an option to start in Claude Desktop on third-party (3P), which uses third-party inference, once a configuration is saved and the app has relaunched. Saving takes two clicks in order: **Apply Changes** and then **Save & Restart**. Before that, fill in a provider, an endpoint and credentials for Microsoft Foundry, the Claude API, an LLM gateway, Amazon Bedrock, Amazon Bedrock Mantle, Claude Platform on AWS, Google Cloud's Agent Platform, or Claude Models on Google Cloud (Anthropic managed). All of this happens in the **Configure Third-Party Inference…** window.